An accounting software vendor has one Slack workspace for engineers, and the lead wants all of its channels to start Claude from the same model choice without editing each channel.

The `model` setting of the Claude Tag API (beta, Claude Enterprise organizations only) does this. It is the default model for new and running sessions. It accepts a model ID or a model line such as `opus`, up to 128 characters, and the value must be one that the organization can use with Claude Tag. The developer sets it once with Update Slack Workspace:

```json
{"settings": {"model": "opus"}}
```

The nearest level's value applies, so channels with no model of their own inherit the workspace's, while a channel that stores one keeps it. If neither channel, workspace nor the organization's Slack defaults set it, `model` is `null`, which means the product's default model.